Migrating code off the Claude API's telemetry destinations beta means updating four field lookups once it stops sending `anthropic-beta: telemetry-destinations-2026-08-11`. Code that deletes a destination (an OTLP endpoint for OpenTelemetry spans) reads `telemetry_destination_id` from the response where it once read `id`. Code that read `last_success_at`, `last_error` or `last_error_at` directly under `delivery_health` looks one level deeper, as in `delivery_health.traces.last_success_at`, because all three sit under `delivery_health.traces`.